**`amount` and `list_amount` in Claude for Government Analytics API cost rows**

`amount` and `list_amount` are fields of the `cost` object in rows from the `/cost` path of the Claude for Government Analytics API, which is in beta. Each holds the estimated cost in US cents, written as a string, and `list_amount` equals `amount`. The value is an estimate and not your invoice. In this example, `"288.678000"` is about $2.89:

```json
"cost": {
  "currency": "USD",
  "amount": "288.678000",
  "list_amount": "288.678000",
  "requests": 73
}
```